Someone who runs a company, a team, a shop or a club can explain how the group operates and have that description turned into a working setup in Fibery. The same person can also have an existing Fibery workspace audited. Both capabilities are claimed by one plugin for Claude, which appears in the marketplace on claude.com under the name Fibery. The listing states the audit function in a short closing line: "Also audits your workspace."